Kwame builds internal tools for a chain of bike shops. He is preparing a group of Claude requests, one per customer review, and planned to label each request with the name of the shop that the review concerns. Many reviews belong to the same shop, so the labels would repeat.

That plan breaks a rule of Message Batches in the Claude API. The label is the `custom_id`, a string ID that the developer provides for each request, and it must be unique for each request within the Message Batch. The same value comes back on the matching line of the results file from `GET /v1/messages/batches/{message_batch_id}/results`. Results may be given out of request order, so `custom_id` is how Kwame finds which answer belongs to which review. He should derive it from something that differs for every request, such as his own review number, instead of the shop name.